**Why wasn't my prompt-cache prefix fully reused?**

When a request to Claude's beta Messages API cannot fully reuse the cached prefix of the request named by `diagnostics.previous_message_id`, the API can state the cause. The comparison runs in the background, so a response is sometimes serialized before that work finishes. In that case the explanation is `null`, which signals a pending diagnosis. Once available, the explanation appears in the response as `diagnostics.cache_miss_reason`.